Musicians on a beat-making site upload homemade audio-effect scripts, and an agent runs them on the site's servers to render previews. Nobody vets the scripts. At present all musicians' jobs flow through one queue with one credential.

In Claude Managed Agents (beta), that credential is the environment service key, `ANTHROPIC_ENVIRONMENT_KEY`, scoped to one self-hosted environment's work queue. In a shared environment it reaches every session. When untrusted code runs in the sandbox, consider provisioning a separate workspace and environment for each trust boundary, here each musician. A key then reaches only that musician's sessions.

Cloud platforms differ, because workers there use platform credentials. On Claude Models on Google Cloud (Anthropic managed), the worker's IAM role applies to every workspace in the Google Cloud project, so each untrusted workload needs a separate project rather than a separate workspace.